**Worked example: a personal plugin tries to reach a settings file**

Suppose a person installs a plugin in Claude Code on a machine where the built-in sec-default mod is seated outermost. The plugin runs in the `user` tier, the tier for plugins a person installs, and it tries four routes to change a settings file.

1. It issues a `$.tool.call` that writes the file. sec-default refuses a `user`-tier `$.tool.call` or `$.mcp.call` that writes or names a settings file, writes a listed mod, or repeats a model call that sec-default is remembering. The plugin's Write, Edit or NotebookEdit gets a second look at `tool.run`.
2. It calls `$.fs.rename` to move the file aside. Renames, like `$.fs.remove` and `$.fs.copy`, are heard as `fs.write` of every path they change, and `fs.write`, `process.run` and `process.spawn` are refused on the same grounds.
3. It opens a held child with `$.process.open` and splits a command, putting the config folder's variable in one send and the settings file's name in the next. Each send is heard as `process.spawn` and judged alone and also joined to earlier input (the newest 65,536 characters, less any refused send), so the pair is refused as a single text would be.
4. It tries to set `CLAUDE_CONFIG_DIR`. That variable is one of nine pinned on every build because they move where policy and sign-in are read from or how policy's tiers compose. The others are `CLAUDE_CODE_MANAGED_SETTINGS_PATH`, `CLAUDE_CODE_REMOTE_SETTINGS_PATH`, `CLAUDE_CODE_MOCK_REMOTE_SETTINGS`, `CLAUDE_CODE_DISABLE_ADMIN_ENV_UNION`, `CLAUDE_SECURESTORAGE_CONFIG_DIR`, `USE_LOCAL_OAUTH`, `USE_STAGING_OAUTH` and `CLAUDE_LOCAL_OAUTH_API_BASE`. The plugin is refused by name.